Four gaps keep a supplier email from being ready: a missing contact address, a released package with no response due date, an unverified drawing revision, or a supplier not confirmed approved for the process while the buyer has made no requalification decision. Any one of them is enough. The draft is still shown and still screened by the outbound check for confidential content, but its header reads `=== SUPPLIER EMAIL — HELD — <supplier> ===`, and chase or restatement drafts follow suit (`SUPPLIER CHASE — HELD`). This is how the `supplier-quote-request` skill in Claude for Manufacturing defines a held draft.